**Q: Beginner question. My Python weather demo forced `get_weather` on Claude Opus 5 with `tool_choice={"type": "tool", "name": "get_weather"}`. Could someone show the Claude Opus 5.6 version?**

Claude Opus 5.6 rejects forced tool calls with a 400 error, so switch to `auto`, turn on strict tool use, and name the tool in the prompt:

```python
client.messages.create(
    model="claude-opus-5-6",
    max_tokens=1024,
    tools=[{**tool, "strict": True} for tool in tools],
    tool_choice={"type": "auto"},
    messages=[
        {
            "role": "user",
            "content": "What is the weather in Paris? Use the get_weather tool.",
        }
    ],
)
```

The list comprehension makes every tool strict. In real code, add `strict: true` only to custom tools whose `input_schema` fits the JSON Schema limitations. Claude Opus 5.6 might still skip the tool, so handle a response with no `tool_use` block.